Age alone does not disqualify an official brand guide; only explicit replacement by a newer version does. A company's approved style guide therefore stays valid during brand discovery however old it is, so long as nothing has explicitly superseded it. That is why the Brand Voice plugin from Tribe AI sets no hard recency cutoff for the AUTHORITATIVE category, its label for official brand documentation, in the source ranking of the discover-brand skill.